The computer toolset class in the Python and TypeScript SDKs for Claude runs the loop for a computer use integration, along with the approval callback that the developer passes in. The class is in beta and serves `computer_toolset_20260801`, the toolset that gives Claude member tools such as `screenshot`, `left_click`, `type` and `zoom`. It works with a driver from either of two origins: start from a partner's driver, or write your own in Python or TypeScript. Handling the tool calls yourself, without the class, remains an option.